**The policy exists, but the pods weren't changed**

A site reliability engineer applied a network policy for her Claude Code self-hosted runners and left the pod template alone. The policy, `claude-runner-egress`, selects pods labeled `egress: agent-proxy`, and hers carry no such label.

Under the runner egress rule for the self-hosted Agent Proxy (public beta), the Kubernetes pod template needs four additions: the label, DNS settings, a hosts entry that maps the proxy's name to its address, and the `net.ipv4.ping_group_range` sysctl.

```yaml
metadata:
  labels:
    egress: agent-proxy
spec:
  dnsPolicy: None
  dnsConfig:
    nameservers: ["127.0.0.1"]
  hostAliases:
    - ip: <proxy-ip>
      hostnames: ["<proxy-host>"]
  securityContext:
    sysctls:
      - name: net.ipv4.ping_group_range
        value: "1 0"
```

She fills in `<proxy-ip>` and `<proxy-host>`. The runners' non-root settings sit in the pod-level `securityContext`, and `sysctls` goes in that same one.